An airline catering group has one script that loops over its kitchens, passing each kitchen's organization ID to collect sign-ins. It runs with the parent organization's key, and the per-kitchen sign-in counts come back empty.

The script is asking for copies that its key cannot see. The Activity Feed of Claude's Compliance API records a sign-in once for the parent organization and copies it to the relevant linked organizations. Requests made with a parent key never include those copies, and adding `organization_ids[]` does not bring them in. Dropping that filter returns the originals:

```bash
curl --fail-with-body -sS \
  "https://api.anthropic.com/v1/compliance/activities?limit=100" \
  -H "x-api-key: $ANTHROPIC_COMPLIANCE_ACCESS_KEY" \
  -H "anthropic-version: 2026-10-21"
```

If each kitchen needs its own copies, the loop has to use a key restricted to that kitchen's organization.